Priya runs operations at a logistics company and has been asked to write next year's plan for getting staff to use AI well. Her first draft is a list of software purchases with a separate list of training sessions, and nothing connects the two.

Claude Academy's tutorial "Building AI-fluent organizations" gives leaders like her a framework for this. It names three levers that drive organizational transformation with AI: the mindsets people hold, the AI-related skills they can use on complex tasks, and the access they have. The three work as one interconnected system. Priya's draft touches access through the purchases and skills through the training, and it leaves mindsets out completely. She can reorganize the plan around all three levers and treat them as connected parts of a single effort.